**Q: If I miss a question during the law-student cold-start interview, does it just get left blank without my knowing?**

The skill forbids that. In Anthropic's anthropics/claude-for-legal repository, the `law-student` plugin's `cold-start-interview` skill tells Claude to review the interview before writing your practice profile, the configuration the plugin's commands read. Claude lists every question that was skipped or answered with a placeholder, says the following, and waits for your reply:

"Before I write your practice profile, here's what's still open: [list]. Want to fill any of these now, or leave them as placeholders?"

A profile with silent gaps is never to be written. Each placeholder should reflect your deliberate choice to skip, not a question that scrolled past because you paused to think.